**Q: I assumed Claude could only summarize an earnings call. Can it actually compare the call to my own valuation model?**

It can, in Claude Cowork. Attach the folder that holds your financial model, and Claude reads the model and checks it against the earnings release and call transcript, which it pulls through the S&P Global connector.

You get two kinds of findings. One is where your forecast was off, for example a reported gross margin of 45.7% against the 42.4% your model implied. The other is which assumptions the transcript doesn't support, such as an FY28E gross margin of 43.0% when management gave no FY28 guidance on the call. You review those flags and decide what to change.